Keeping a long creative run inside budget is handled by spending limits and hard-stop guards, while approval and cost cards appear ahead of any spending of credits. A user who asks for a brand launch video therefore sees those cards first. These controls are part of Magnific Agent, the agent built on Claude by the AI creative platform Magnific.